After a long and useful discussion about why a mobile app crashes, Claude Code applied a fix that made things worse. Aisha wants the files back as they were, yet she doesn't want to lose the discussion.

The rewind menu in Claude Code separates the two. She runs `/rewind`, sees the prompts she sent during the session, selects one, and picks an action:

* **Restore code** reverts file changes and keeps the conversation. This is her case.
* **Restore conversation** rewinds to that message and keeps the current code.
* **Restore code and conversation** reverts both to that point.
* **Never mind** returns to the message list without changes.

If the two options that restore code are missing, the selected checkpoint (the restore point created by that prompt) has no tracked file changes to revert.